`user.message` is the event type that carries a user's message to a Claude Managed Agents (beta) session. Its `content` is a list of blocks, and a text block has `"type": "text"` plus the `text` itself. The Python SDK delivers it through `client.beta.sessions.events.send`, which takes the session ID first and an `events` list:

```python
client.beta.sessions.events.send(
    session.id,
    events=[
        {
            "type": "user.message",
            "content": [{"type": "text", "text": "Create a Python script that generates the first 20 Fibonacci numbers"}],
        },
    ],
)
```